# A test plan for your compaction handler

These cases exercise code that reacts to `compaction` blocks from threshold compaction, the beta Claude Messages API feature enabled by the `compact_20260112` edit. "Running" means an async tool call whose latest `tool_result` before the block has `status: "running"`.

**Case 1: message thread, `content` is `null`, nothing running.** Accept any of three recoveries: resending the same request (same `previous_message_id` for a continue request), writing your own summary, or sending the full conversation without `thread`, where `instructions` is allowed. Simulate a second `null` too, since a retry can fail again, for example on a request with `tools`.

**Case 2: as case 1, with `stop_reason` of `"refusal"`.** Expect one of the last two recoveries, because a resend might be refused again.

**Case 3: thread, `null` content, call running.** Assert that no homemade summary is written: a thread built from it lacks the call, so later results would have nothing to answer. A resend or a full conversation without `thread` passes. After `"refusal"`, expect the full conversation without `thread`.

**Case 4: thread, summary present, running result only in the triggering request.** The search must cover every message you sent, that request included. Expect no new thread. Expect a request without `thread` that has the edit, the earlier messages, and the block after them. A thread may be created only at a later block with a summary and no running call.

**Case 5: no thread, history trimmed to the block plus the last three messages.** Run it once with a running call, and once with a `tool_result` in those three messages whose call is older than they are. Both times, the list stays intact, the response is appended, and the request continues. Locate the block directly rather than through `stop_reason`.